The `/pre-meeting` skill in Anthropic's Claude for Financial Advisors plugin builds a client review prep document, and part of that work can involve creating a new portfolio in a portfolio analytics platform such as BlackRock Advisor Center. When it does, the skill tells Claude to save the portfolio as a saved household under a dated name and never to write over an earlier one:

```
"{Household Name} — Pre-Meeting {YYYY-MM-DD}"
```

Each part has a job. The household name lets the advisor find it, the skill name shows what produced it, and the date keeps it as the record of that particular prep.